While reviewing a recipe app's backend, an engineer finds a long list of old SPIRE signing keys registered with Anthropic. A script appends each new key, and nothing ever deletes one. Is the pile harmless?

It isn't. In Workload Identity Federation, a federation issuer with an inline JWKS (a JSON Web Key Set registered directly, with no discovery URL lookup) trusts every key it holds. Stale keys remain trusted indefinitely.

SPIRE rotates JWT signing keys often, by default on the CA's schedule (`ca_ttl`, 24 hours), and the inline JWKS has to be updated at every rotation. The script needs two steps:

- Add the new key before workloads begin presenting JWT-SVIDs, SPIRE's signed identity tokens, that were signed with it.
- Remove each superseded key once the tokens signed with it have expired.

Without the second step, keys SPIRE has retired can still validate tokens for Claude API access.